An in-house counsel is tired of telling software each step of a job in order and would prefer to state the result she needs. CoCounsel Legal, Thomson Reuters' professional-grade legal AI platform, was rebuilt to work that way. It used to run separate skills one after another. Now built on Anthropic's Claude Agent SDK, it plans, delegates and orchestrates across tools and content sources in real time, so a professional can define the outcome instead of dictating every step. Anthropic's July 8, 2026 article on Thomson Reuters presents the rebuild as an example of the company's agent-first design, in which one agent has access to hundreds of company tools at once. The article also states that customer data remains protected and is not used to train third-party models.